**Few or no citations in a successful Claude API response**

Sometimes a Claude API request with citations enabled completes without an error, yet the answer from a supported model such as `claude-opus-5-6` carries few source references or none. One possible cause is the wording of the prompt. An instruction that demands nothing but JSON can have this effect, whether it sits in the system prompt or in a user prompt. "Return only a JSON object, no other text." is an example of the JSON-only wording to leave out when citations matter.